**Can the Claude API tell me why a prompt cache missed, without me logging request bodies?**

Yes, on platforms that offer cache diagnostics. The feature compares consecutive requests on the server, so you don't need payload logs. It is opt-in, and the `diagnostics` object has to be on every request. On the first one, set `previous_message_id` to null:

```json
"diagnostics": {"previous_message_id": null}
```

On each later request, set `previous_message_id` to the `id` of the previous response. Leaving the object off a request typically means the next one gets `previous_message_not_found`, with no comparison made. When the requests do diverge, `diagnostics.cache_miss_reason.type` names where. Check that your platform supports the feature before relying on it.